To let Claude learn today's date and the present time in a Python application that uses the Claude API, a developer needs only a few lines built on Python's datetime module. `datetime.now()` supplies the moment, `strftime` turns it into text, and a validation check guards the input. Put together, they form a tool function (a function Claude can call for extra information) named `get_current_datetime`:

```python
def get_current_datetime(date_format="%Y-%m-%d %H:%M:%S"):
    if not date_format:
        raise ValueError("date_format cannot be empty")
    return datetime.now().strftime(date_format)
```